Intuit Accountant Suite, a plugin in the Claude marketplace, covers several core bookkeeping tasks. Its listing names them directly: categorizing transactions, matching transactions, reconciling accounts, and closing the books. These are done on the client books that the plugin brings into Claude, so the work happens within a Claude conversation connected to those records.